Hana's Python assistant for a catering business has finished three lookups that Claude requested together: menu prices, van availability, and staff schedules. She holds three answers and isn't sure how to add them to the conversation.

After parallel tool calls in the Messages API, every `tool_use` block (Claude's request for one tool) gets exactly one `tool_result` block, and all of the results go in the next user message. She appends Claude's response first and the results second:

```python
messages.append({"role": "assistant", "content": resp.content})
messages.append({"role": "user", "content": results})
```

`resp` is Claude's response, and `results` is the list of three `tool_result` blocks, each with a `tool_use_id` that holds the `id` of the call it answers. Hana should not split them across separate messages, because that reduces parallel tool use.